To diagnose an on-chain collection run in Tres Finance that worked for some wallets but not for others, the place to look is Data Collection logs in the TRES UI. Such mixed outcomes are possible, and the response fields `status` and `message` summarize the run without the deeper detail. Those two fields come from `triggerCommit`, the mutation that starts a commit, and the TRES Finance plugin's `tres-data-collection-commit` skill for Claude Code describes the situation as partial failures.